Imagine an extraction request written for Claude Haiku 4.5 that sets `top_k` and finishes by supplying the opening words of the assistant's reply. Sent to Claude Haiku 5.5, it has two separate problems. Supplying a final assistant message is prefill, which this model answers with an error; the fix is to make a user turn the last entry in `messages`. The `top_k` field is a sampling parameter, and like `temperature` and `top_p` it can trigger an error, so all three should be omitted.